A freelance translator's project tool has a "Close project" menu, and the developer must decide what happens to the glossary the agent built up. The mockup offers "Remove", "Shelve" and "Reopen shelved project".

The glossary lives in a Claude Managed Agents memory store (beta), which is persistent memory shared across sessions in a workspace. Two separate operations retire a store:

```
DELETE /v1/memory_stores/{memory_store_id}          (DeleteMemoryStore)
POST   /v1/memory_stores/{memory_store_id}/archive  (ArchiveMemoryStore)
```

"Remove" maps to the delete and "Shelve" maps to the archive. The third menu item has nothing to call, since the API has no unarchive operation and archiving cannot be reversed. An archived glossary can still be read through the API, but it cannot be written to or attached to new sessions, so the tool should ask for confirmation before shelving. Both requests use the `agent-memory-2026-07-22` beta header.